# How to Control Which Tunnels `anthropic_beta_tunnels` Fetches

This guide covers the three optional arguments of the `anthropic_beta_tunnels` data source in the Anthropic Terraform provider, which is in public beta. The arguments are `include_archived` (a Boolean), `max_items` (a Number) and `betas` (a List of String).

**Step 1: Declare the provider.** Use `anthropics/anthropic`, the only official source address, and then run `terraform init`. A provider installed from any other address could read your Anthropic credentials.

```hcl
terraform {
  required_providers {
    anthropic = {
      source = "anthropics/anthropic"
    }
  }
}
```

**Step 2: Decide whether archived tunnels belong in the list.** Because `include_archived` defaults to false, archived tunnels stay out of the results until you set it to true.

**Step 3: Decide whether to cap the fetch.** Give `max_items` a number to set the most items that will be fetched. Leaving it unset, or setting it to 0, fetches every item.

```hcl
data "anthropic_beta_tunnels" "sample" {
  include_archived = true
  max_items        = 25
}
```

This block admits archived tunnels into the results and fetches no more than 25 items.

**Step 4: Add beta header values only if you need extra ones.** The data source puts `mcp-tunnels-2026-06-22` in the `anthropic-beta` request header on every call, so you do not have to list it yourself. Values placed in the data source's `betas` argument are sent in addition to that fixed value and in addition to whatever the provider-level `betas` setting contains. The example above omits `betas` and still sends `mcp-tunnels-2026-06-22`.